**`"state": null` counts as in effect**

A `null` `state` inside a Security posture `attestation` object from the Claude Compliance API means the same as `in_force`. It occurs on manual controls only. These two are the complete set of values that make an attestation count. `review_due`, `setting_changed`, `check_passing` and any state the code has never seen are all read as not in effect. In Python, JSON `null` parses to `None`:

```python
def counts(attestation):
    return attestation is not None and attestation["state"] in ("in_force", None)
```